"Is two enough, or do I need a crowd?" A graduate student building a small lab website is unsure how many agents to put on the job.

The multi-agent-swarm plugin's launch command for Claude Code, shown in the command-development skill of Anthropic's plugin-dev plugin, answers this with a sizing hint on every option. When no task list file has been provided, its first question uses AskUserQuestion, the tool for multiple-choice prompts:

```markdown
Question: "How many agents should we launch?"
Header: "Agent count"
Options:
  - 2 agents (Best for simple projects)
  - 3 agents (Good for medium projects)
  - 4 agents (Standard team size)
  - 6 agents (Large projects)
  - 8 agents (Complex multi-component projects)
```

By these descriptions, a simple site points to 2 agents, while 8 is meant for complex projects with many components. The chosen number matters later: in Guided task creation, the command loops once for each agent.